Adam Ward's weekly sales digest at Anthropic carries a hard rule in its prompt: never invent a URL. Ward reported that in an early run, an event had no URL in the events sheet, and Claude composed a plausible-looking one that led nowhere. Since that fix, a link renders only if its address comes character for character from the sheet. A later version of the Claude Code digest removed linkless events from the briefing entirely.